**Q: My Zoom integration broke and I can't even tell which part is failing. Does the Zoom plugin for Claude have anything for that?**

It has `/debug-zoom`. This slash workflow in the Zoom plugin, from Anthropic's `anthropics/knowledge-work-plugins` repository, triages a broken Zoom integration and isolates the failing layer, which is exactly the question you are stuck on.

Type the command and describe the symptom after it. The plugin's README illustrates this with a broken webhook:

```text
/debug-zoom My Zoom webhook signature verification fails in production but not locally
```

That example states both what fails (signature verification) and where it fails (in production, but not locally). The workflow is implemented as a skill at `skills/debug-zoom/SKILL.md`.